**Comparing supplier quality clauses: what sets the requirement**

The quality-clauses reference in the supplier-quote-request skill of the Claude for Manufacturing plugin names nine quality clauses, the requirements a supplier must meet in order to ship a part: certification, material certification, first article inspection, PPAP submission, certificate of conformance, right of access, change notification, record retention and lot traceability. The table compares six of them.

| Clause | Obligation on the supplier | Detail that defines it |
|---|---|---|
| Certification | Hold a current registration to the applicable standard | ISO 9001 general, AS9100 aerospace, IATF 16949 automotive |
| PPAP submission | Submit the automotive production-part approval package | A stated submission level |
| Right of access | Permit audits | By the plant, its customer and the regulator |
| Change notification | Notify before making a change | Process, sub-tier supplier or location |
| Record retention | Hold records | A stated period |
| Lot traceability | Maintain lot identity | Through the supplier's own process |

Lot traceability has a downstream effect. The skill says that the supplier's upkeep of lot identity is what makes the plant's own traceability possible.

PPAP submission is the clause whose cost the skill singles out, because the level changes the cost materially. At level 1 the submission is a warrant. At level 3 it is a full package containing dimensional results, material and performance test results, process flow, PFMEA and control plan. The skill counts a quote at the wrong level among the more common cost surprises and calls it real and unpleasant.